**Comparing the two skills in the Sight Reading plugin for Claude**

The Sight Reading plugin for Claude includes two skills, `piano-exercises` and `piano-lesson-plan`. The first is for sight-reading exercises, which are pieces of music meant to be played at first sight. The second is for lesson plans for any piece. They differ in what they start from and in what they deliver.

| | `piano-exercises` | `piano-lesson-plan` |
|---|---|---|
| Job | Writes new piano sight-reading exercises | Plans a piano lesson and the week's practice for a student |
| Music involved | Newly written exercises | Any piece |
| Starting point | A chosen level from 1 to 6 | What the teacher says about the student and the problems, or an attached score |
| Result | A PDF to print and a page that plays the exercises aloud | A plan for the lesson and for the week's practice |

For `piano-exercises`, the level sets the stage of playing that the exercises are written for. The scale from 1 to 6 spans first lessons at the low end to about four years of playing at the high end.

With `piano-lesson-plan`, the teacher can describe the student and the difficulties in words. The skill can also work from an attached score, the written music for the piece, in either MusicXML (a file format for music notation) or PDF. PDF thus appears on both sides of the plugin: `piano-exercises` makes PDFs as output, while `piano-lesson-plan` accepts a PDF score as input.